**Headers on a Send Events curl request (Claude API)**

Send Events, the beta Claude Managed Agents endpoint for posting events to a session, is called on the Claude API in Anthropic's curl example with four headers:

```bash
-H 'Content-Type: application/json' \
-H 'anthropic-version: 2026-10-21' \
-H 'anthropic-beta: managed-agents-2026-04-01' \
-H "Authorization: Bearer $ANTHROPIC_API_KEY"
```

`Content-Type` marks the body as JSON, `anthropic-version` carries the value `2026-10-21`, `anthropic-beta` names the Managed Agents beta, and `Authorization` passes the Anthropic API key as a bearer token.